The regex in a `pattern` keyword has to avoid several features when the schema is for Claude structured outputs:

* Lookahead and lookbehind assertions, such as `(?=...)` and `(?!...)`
* Backreferences to groups, such as `\1` and `\2`
* The word boundaries `\b` and `\B`
* Complex `{n,m}` quantifiers with large ranges

The restriction is the same for JSON outputs and strict tool use, and complex patterns might result in 400 errors. Some rules and limits differ on Claude 5.5 and earlier models.